`/slack:draft-announcement` is a slash command in the Slack plugin for Claude Code, part of Anthropic's `knowledge-work-plugins` repository. Given a topic, it drafts a well-formatted Slack announcement on that topic and saves it as a draft.

```
/slack:draft-announcement <topic>
```

Its single argument, `<topic>`, says what the announcement is about, and the result of the command is the saved draft.